`bootstrapHeadersHelper`, the Claude Desktop key (since 1.32885.1) that points to an executable printing bootstrap request headers, can serve as the only authentication to a bootstrap server, the HTTPS endpoint that returns a user's configuration. This applies when `bootstrapOidc`, the key describing the organization's OpenID Connect identity provider, is unset. Claude Desktop then accepts the helper's headers as sufficient authentication and requires no per-user sign-in for the bootstrap fetch. When a per-user sign-in runs as well, the token from that sign-in takes priority for the `Authorization` header.